A locksmith-training app is moving its handling of declined questions from the API's side into its Python client. The developer pastes over the old backup list, where every model was marked `"speed": "standard"` so that backups ran at the normal pace.

That value belongs to server-side fallback, where the Claude API runs the backup attempt and `"standard"` means standard speed. Client-side fallback, which uses the SDK's refusal fallback middleware, calls for something else: each entry should set `speed` to `null`, not `"standard"`. A null value removes `speed` from the retried request. In Python, null is written `None`:

```python
BetaRefusalFallbackMiddleware([{"model": "claude-opus-4-8", "speed": None}])
```

Deleting the field from the entry is not a substitute. When the original request used fast mode (`speed: "fast"`), an entry without `speed` retries at `"fast"`, which returns a 400 error on a model with no fast mode.